**The progress bar in the multi-line Claude Code status line example**

The context progress bar in the multi-line example is a 10-character string shown in the status line, the customizable bar at the bottom of Claude Code. The script reads `context_window.used_percentage` from the stdin session JSON, uses 0 if it is null, and truncates it to an integer. Dividing that integer by 10 gives the count of filled `█` blocks, and `░` pads the remaining positions. The Python version:

```python
pct = int(data.get('context_window', {}).get('used_percentage', 0) or 0)
filled = pct // 10
bar = '█' * filled + '░' * (10 - filled)
```